Omar, a DevOps engineer, has a script that warns Claude when the terminal points at the live environment. He phrased the output like a stern system command in capital letters. Instead of quietly taking it into account, Claude brings the text to his attention in the chat.

The script is a Claude Code hook that returns `additionalContext`, a string inserted into Claude's context window. Wording matters here. Text framed as an out-of-band system command can trigger Claude's prompt-injection defenses, and then Claude surfaces it to the user instead of treating it as context. The fix is to state facts and drop the imperative tone. Lines such as "The deployment target is production" or "This repo uses `bun test`" read as project information:

```json
{
  "hookSpecificOutput": {
    "hookEventName": "SessionStart",
    "additionalContext": "The deployment target is production"
  }
}
```